`CLAUDE_CODE_EXPERIMENTAL_CODE_MODE` turns on Code Mode in Claude Code. It can do so from your shell, user settings, or a `--settings` file, and not from managed, project, or local settings. A `0` in the shell, user settings, a `--settings` file, or managed settings keeps Code Mode off whatever is set elsewhere. When managed settings contain a `1`, Claude Code ignores a `1` in your shell, so put your own `1` in `~/.claude/settings.json`:

```json
{
  "env": {
    "CLAUDE_CODE_EXPERIMENTAL_CODE_MODE": "1"
  }
}
```